Looking at members of a Claude organization is logged in the Compliance API activity feed, in addition to changes such as invites and removals. Viewing one user produces an activity whose `user_id` holds the tagged ID of the person viewed, and its type is `org_user_viewed`. Listing the organization's users produces a separate type with a plural name, `org_users_listed`. A request for both looks like this:

```
GET /v1/compliance/activities?activity_types[]=org_user_viewed&activity_types[]=org_users_listed
```